**Python example for having Opus take over when `claude-fable-5-2` declines?**

Use server-side refusal fallbacks, a beta in which the Claude API re-runs a policy-declined request on another model inside the same call. Go through `client.beta.messages.create`, name the beta, and list the backup model in `fallbacks`:

```python
import anthropic

client = anthropic.Anthropic()
response = client.beta.messages.create(
    model="claude-fable-5-2",
    max_tokens=16000,
    betas=["server-side-fallback-2026-07-01"],
    fallbacks=[{"model": "claude-opus-4-8"}],
    messages=[{"role": "user", "content": "..."}],
)
```

Note that `fallbacks` here is a list of objects, each with a `model` key. If Claude Fable 5.2 declines, `claude-opus-4-8` receives the same request. The parameter is rejected by the Batches API and isn't available on Amazon Bedrock, Vertex AI or Microsoft Foundry.